Watching an agent's session from a terminal window is possible in Claude Managed Agents (beta), and so is launching the graphical session viewer from the command line. The viewer that opens is the same one found in the Claude Console, which is restricted to Developers and Admins. One command of the `ant` CLI handles either choice: `ant beta:sessions connect`.